**After listing chats, do I have to join the metadata back onto the messages myself?**

*Our eDiscovery export lists claude.ai chats through the Compliance API, then pulls messages per chat. Should I carry the chat name and owner over from the list call?*

There's no need. Get chat messages (`GET /v1/compliance/apps/chats/{chat_id}/messages`) returns the chat's metadata along with the messages: fields such as `id`, `name`, `created_at`, `updated_at`, `deleted_at`, `href`, `model`, `organization_uuid`, `project_id`, `user` and `tags`. The messages arrive in a `chat_messages` array sorted by `created_at`.

```bash
curl --fail-with-body -sS \
  "https://api.anthropic.com/v1/compliance/apps/chats/claude_chat_01H5CWunD7RpVJ5bHa8RCkja/messages" \
  -H "x-api-key: $ANTHROPIC_COMPLIANCE_ACCESS_KEY" \
  -H "anthropic-version: 2026-10-21"
```

The endpoint is available only to Claude Enterprise organizations and needs a Compliance Access Key with the `read:compliance_user_data` scope. An Admin API key gets 403 Forbidden.